Hana's note-taking bot joins university seminars as an ordinary participant. Before she tries to pull the professor's slides, she wants to know what the bot has to do, and be allowed to do, first.

The Zoom plugin's guide to the Zoom Meeting SDK on Windows (anthropics/knowledge-work-plugins) sets two requirements for receiving screen share raw data, the YUV420 frames of a shared screen. First, the app must call `StartRawRecording()` on the recording controller before it subscribes to the share. Second, it must have recording permission, meaning it is the host, a co-host, or has been granted recording permission. A participant bot like Hana's therefore needs that grant. The guide's example keeps this order:

```cpp
SDKError err = g_recordController->StartRawRecording();
if (err != SDKERR_SUCCESS) return;
// create the renderer and find the sharing user, then:
err = g_shareRenderer->subscribe(userId, RAW_DATA_TYPE_SHARE);
```